An office manager at an architecture studio handles meeting invitations, inbox replies and small reimbursement forms all week. Before trying an AI that works inside her browser, she asks which everyday chores its maker has used it for.

Anthropic answered this for Claude in Chrome, its browser extension, when it announced the pilot on August 25, 2025. The company said that within Anthropic it had seen appreciable improvements using early versions for five kinds of work: managing calendars, scheduling meetings, drafting email responses, handling routine expense reports and testing new website features. The first four match her week closely. This was Anthropic's own account of internal use with early versions. In the same announcement, Anthropic cautioned that some vulnerabilities remained to be fixed before it could make Claude in Chrome generally available.